**Claude Code with a Claude Console API key instead of the Enterprise login: covered by the BAA or not?**

It depends on zero data retention (ZDR). In a Claude Enterprise organization that has the HIPAA configuration applied, members can use Claude Code with a Claude Console API key, and those sessions always run without the HIPAA configuration. If the Claude Console organization that owns the key has ZDR enabled, the sessions are covered under Anthropic's Business Associate Agreement (BAA), and the coverage comes through ZDR. If that Console organization lacks ZDR, the sessions still work but aren't covered, so keep protected health information (PHI) out of them. Check the Console organization's ZDR status before anyone processes PHI this way.